**Cancelling a request over MCP Streamable HTTP**

To cancel on the Streamable HTTP transport of the Model Context Protocol (MCP), revision 2026-07-28, a client closes the Server-Sent Events response stream. The closed stream is the signal, and the server expects no further message. This fits a broader rule of the revision: the core protocol defines no notifications from client to server over Streamable HTTP. Its one client-sent notification belongs to the stdio transport alone and is named `notifications/cancelled`.